**How can I see a record of when Anthropic uses my Cloud KMS key?**

Turn on Data Access audit logs for Cloud KMS, both the Data Read and Data Write types. With them enabled, Cloud Logging records Anthropic's use of the key you provide for customer-managed encryption keys (CMEK) in Claude.

These logs are off by default in Google Cloud, so someone has to enable them deliberately. Treat this as one of the Google Cloud prerequisites for CMEK with Google Cloud KMS and do it before you start, alongside turning on the Cloud KMS API. Google explains the configuration at `https://docs.cloud.google.com/logging/docs/audit/configure-data-access`.